**We page the on-call engineer whenever a Managed Agents session emits `session.status_terminated`, since terminated means it crashed. Why are we getting alerts for jobs that seem to have gone fine?**

The alert rests on a wrong assumption. In Claude Managed Agents, `session.status_terminated` fires on completion or on error, so a session that finished successfully can produce it just as a failed one does. What the event tells you is that the session has ended and is irreversibly unusable.

Use it as an end-of-life signal, and start a new session if there is more work. For failure alerting, the event type alone is insufficient. Errors that occur during processing are reported through their own event, `session.error`, which is worth consulting before you page anyone.